Claude Tag's access in a Slack group DM (a direct message among several people) comes from two levels of admin setup: the workspace and the organization. Whatever connections, instructions, and repositories an admin set at those levels are what Claude uses in the conversation. A connection that an admin attached to one channel is excluded and does not apply in the group DM.